**Getting a 400 from the Compliance API security posture endpoint. Why?**

Three conditions make `GET /v1/compliance/organizations/{organization_id}/security_posture` return 400, so check each one:

1. The `anthropic-version` header is missing, or its value is not an available version of the Claude API. This header is required.
2. The URL has a query parameter. The endpoint accepts none, so it offers no filter, and any query parameter causes the error. To narrow the results, fetch the whole list and filter it in your own code.
3. The Compliance API is not enabled for the parent organization of the API key.

The endpoint's other header, `x-api-key`, is listed as optional.